A garden-design chat picks a model per message: short questions go to Claude Haiku 5.5, and full planting plans go to a different model. On each handoff, the developer's code sends only the latest three messages, on the theory that the new model can start fresh.

That handoff code is a router, and a fallback that retries on another model is in the same position. When either one moves a conversation between models in a setup that includes Claude Haiku 5.5, the application should keep sending the conversation's whole history in `messages`. The three-message shortcut should be removed so that every earlier turn travels with the request.

One caution remains even with the full history in place: some model switches drop the conversation's reasoning. The developer should check which switches the router makes and should not assume that earlier reasoning survives each of them.